`e.type` gives Ruby code a value for classifying a failed Claude API call. It is available on a rescued `Anthropic::Errors::APIStatusError` in the Anthropic Ruby SDK and returns a Symbol. `:rate_limit_error` and `:overloaded_error` are two examples among others, so comparisons should use Symbols and allow for additional types.

```ruby
begin
  client.messages.create(...)
rescue Anthropic::Errors::APIStatusError => e
  puts e.type  # :rate_limit_error, :overloaded_error, etc.
end
```